A data engineer worried that records stored in an old file layout might come out subtly wrong once the program reading them was rewritten, and that nobody would notice until after the switch. For weeks 5-8 of its example timeline, the first full migration from on-premise servers to cloud, Anthropic's Code Modernization Playbook calls for parallel run capabilities. In a parallel run, the modernized code operates alongside the legacy system and the two sets of outputs are compared for validation. The playbook also names the challenges to address in this phase: converting binary data formats to structured ones, transforming sequential data into relational data, and reimplementing procedural subroutines as modern services. Production cutover follows by week 8.